Claude Cowork reviews Anthropic's quarterly board deck for Alice Fong, who works in corporate finance and strategy. She hands it the file with two requests. The first is to validate that every number and claim reconciles to a single source of truth. The second is to read the narrative the way a board member would and flag places where it contradicts itself or assumes context the reader does not have. Fong says Claude catches things she would otherwise miss, every time the numbers move.